A junior equity research associate spends her days pulling company data and building spreadsheet models. She has access to Claude but wants someone to walk her through real tasks one step at a time, not give her a general overview.

The finance tutorials on Claude.com are made for this. Anthropic's guide to Claude for the financial industry lists them as step-by-step guides and names several of their topics: financial analysis workflows, using PitchBook and FactSet for research, installing the financial services plugins, and Excel-based modeling. The guide adds "and more," so those four are not the only subjects.

For her work, the tutorials on PitchBook and FactSet address the research side and the Excel-based modeling tutorials address the spreadsheets. If her team decides to adopt the financial services plugins, the installation tutorial covers setting them up.